According to Books Sync, a reference file in the payroll-prep skill of Anthropic's small-business plugin, a standard payroll journal entry has three credits. Payroll liabilities for taxes withheld are credited with the employee withholding. Payroll liabilities for employer taxes are credited with the employer share. Cash is credited with the net pay actually disbursed.